**Will Claude hold off on deploying until my async tests pass?**

*The agent has `run_tests` and `deploy`. Tests are now async. If the running result says "don't deploy yet", is that enough protection?*

No. With async tools on the Messages API, on Claude Opus 4.8 and newer models, Claude keeps working after you answer a call with `status: "running"`. It can call a risky tool, such as a deploy or a payment, before an approval or a check has passed. Tools like these are where safe handling of tool output matters most.

Put the gate in your own code, and don't rely on how Claude reads a tool result. Your `deploy` handler should confirm from the application's own records that the tests finished and passed, and refuse to run otherwise.